Literal interpretation is how Claude Opus 4.8 handles a prompt, and it is most noticeable at lower settings of the effort parameter, which trades capability against speed and cost. The model will not quietly extend an instruction from one item to another, and it will not infer a request you never made. Where an instruction should apply broadly, spell out its reach:

```text
Apply this formatting to every section, not just the first one
```